An admin who wants to know how many tokens each user consumed and what that cost needs a per-user view, which the Claude Enterprise Analytics API provides through `user_usage_report` and `user_cost_report`. A different question is how the organization's totals look over time, and that one is answered by `usage_report` and `cost_report`. Both pairs were in public beta as of May 7, 2026.